# Briefing: Working with Code and Visuals in a Claude Cookbook

**Subject:** what the cookbook-audit skill's style guide in the anthropics/claude-cookbooks repository asks of a notebook's code cells and core sections.

**The install cell.** Output from pip can be very noisy, so the guide calls for `%%capture`, which keeps it out of the Jupyter stdout. Its good example installs everything with a single command:

```python
%%capture
%pip install -U anthropic scikit-learn voyageai
```

The contrasting bad example gives each package its own `%pip install` line.

**The unit of teaching.** In the Core Cookbook Sections, the main body of a notebook, each feature or concept has its own section. The guide wants that section to teach "through demonstration, not documentation." It warns against feature dumps, against over-explaining the obvious, and against code without context.

**Text around each code block.** Explanation belongs on both sides of the code. Before a block is introduced, the notebook says what the block is about to do. After it has run, the notebook says what was just learned.

**Freedom of shape.** Authors may include an architecture overview, show an entire project, or build toward a larger one. These are options that the guide offers, not requirements.

**Visuals.** Long content may be broken up with visuals. Where an author has a choice, the guide prefers inline images over links to external content.